The head of operations at a property management company has a whiteboard with twenty complaints from staff and no agreed order for tackling them. Several managers want to put AI on everything, and he doubts that every step needs it.

The "plan" component of FDE App, a Claude marketplace plugin described as a Forward Deployed Engineer, addresses both problems. According to the plugin's listing, plan ranks pains around the one constraint, drafts a Roadmap and turns approved candidates into Projects. It also sorts each step into one of six options: remove, code, decision model, LLM (large language model), agent or person. He would use plan to rank the twenty complaints, review the drafted Roadmap and approve the candidates that should become Projects. The sorting answers his doubt, because removing a step, writing code or keeping a person are options alongside an LLM or an agent.